"Using LLMs to secure source code," Anthropic's May 27, 2026 guide to working with Claude Opus, records a lesson that multiple security teams shared: product engineers who are sent a pile of findings where a majority are non-exploitable will lose trust in the reports and give up. Those teams also prioritize critical and high findings so that engineers downstream are not overwhelmed. Other teams pointed the model at their existing backlog, made up of open findings from prior scanners, prior models and bug-bounty intake, and cleared hundreds of stale items in days.